**Q: I key background work by `task_id` in my TypeScript Agent SDK app. After Claude resumed a subagent, a notification got matched to the wrong run. Isn't `task_id` unique per run?**

It isn't. A background task can run more than once under the same `task_id`, and resuming a subagent is one such case. Each run has its own `run_id`. When a run's notification reaches your session as a user message, that value appears as `runId` on the message's `task-notification` origin.

Compare `runId`, not `task_id`, to tell which run a turn belongs to. Arrival order won't settle it, since a notification can show up after the task's next run has started and still carries the earlier run's ID. This requires TypeScript Agent SDK v0.3.292 or later.